# Design note: an admin form for editing Claude API environments

This note covers an internal form built on the Claude API's beta Update Environment method, and decides which controls are editable.

**One data model for both kinds of environment.** The method returns a `BetaEnvironment`, a single resource that represents cloud and self-hosted environments alike. The form can read `id`, `name`, `description`, `metadata`, `config`, `scope`, `archived_at`, `created_at` and `updated_at` from it. The top-level `type` field is `"environment"`, so the kind of environment has to be read from `config.type` instead.

**Environment type is read-only.** The request's `config` may be a `BetaCloudConfigParams`, a `BetaSelfHostedConfigParams` or null, but the type is set at creation and stays fixed. A `config.type` that disagrees with the stored type draws HTTP 400 with the error code `invalid_config_type_change`. The form shows the type as a label and offers no switch.

**Visibility is a two-option control.** The `scope` parameter takes `"organization"`, which makes the environment visible to all accounts, or `"account"`, which limits visibility to the owning account alone.

**Cloud configuration displays in two panels.** In a sample response for an environment with `config.type` of `"cloud"`, the `config` holds two objects. The `networking` object has `type: "limited"` together with `allowed_hosts`, `allow_mcp_servers` and `allow_package_managers`. The `packages` object has `type: "packages"` and six lists: `apt`, `cargo`, `gem`, `go`, `npm` and `pip`. In that sample, `pip` contains `pandas` and `numpy`, and `allowed_hosts` contains `api.example.com`.